**Controls in the Claude for Google Workspace sidebar**

The sidebar of Claude for Google Workspace (in beta for Google Docs, Sheets, and Slides) includes several controls beyond the chat box. A model picker sets which Claude model handles the conversation. A "Search the web" toggle lets Claude look things up, and it is off by default. The + menu lists the connectors that your organization has enabled in Claude. You cannot add new connectors from the sidebar; that is done at claude.ai.